Double-spend detection in the Claude Cookbook's MongoDB Atlas fraud-review agent, built on Claude Managed Agents, draws on AP2 receipts written at approval time. When `record_decision` approves a transaction, the Python handler in the host application fetches three fields from MongoDB. A rejection, or a transaction without a `mandate_id`, produces no receipt.

```python
txn_doc = coll.find_one(
    {"transaction_id": inp["transaction_id"]},
    {"checkout_mandate_jwt": 1, "mandate_id": 1, "agent_pk": 1},
)
```

With a `mandate_id` present, the handler hashes `checkout_mandate_jwt` using SHA-256. It then passes the `mandate_id`, `agent_pk`, that hash and "approve" to `store_mandate_receipt`.